**Writing an error handler for the Claude Compliance API. Can the 404 branch just be "deleted, move on", or does it need sub-cases?**

It needs sub-cases. A 404 that names a resource usually means the ID was deleted or never existed, but these 404s don't prove content is gone:

- A bare `Not found` means the request didn't authenticate or the path doesn't exist. On the Security posture endpoint it has other causes.
- `Local sessions are not available.` means the endpoints for sessions on users' machines are unavailable to your parent organization.
- A `pending` remote (cloud) session's messages endpoint returns 404 until the session starts.
- In the new projects experience, an older file ID can fail while the file remains, and not every project is returned.